**I've fetched a checkpoint. How do I know Anthropic signed it, and do I email someone for the public key?**

No email is needed. For the Access Transparency transparency log (beta), verification keys are served in-band: the verifier keys endpoint in the Compliance API returns the public keys that sign checkpoints, the short text documents stating the log's origin, size and root hash. Anthropic also publishes a list of key fingerprints. A checkpoint signature made by a key on that published list proves the checkpoint came from Anthropic's log. The signature establishes where the checkpoint came from. Showing that earlier history was not rewritten takes a consistency proof from a checkpoint that you saved previously.